To keep a Claude API prompt cacheable when code stamps each call with something unique, either delete the stamp or relocate it to the very end of the prompt. Left in an earlier spot, it makes every request differ from that point on, and prompt caching cannot reuse what comes after. The inputs that need this treatment are the ones classified as changing per request, such as random IDs, timestamps and UUIDs.